Automatic import leaves several items behind when Claude Desktop moves to the Enterprise Admin Console. Users set up these again:

- Links on each project's page, and access to a project's folder in Chat
- Design systems added on the computer
- Sidebar pins of sessions and scheduled tasks
- Marketplaces they added, plugins from them, and optional organization plugins that the migration skipped
- App preferences for the model and notifications
- Per-tool permissions other than turned-off or ask-first choices, which carry over on 20.12914.0 or later
- "Always allow" choices in Claude tab tasks and in scheduled tasks